**Q: Should I use `parse()` or `create()` if I need to know when Claude's schema enforcement failed?**

Either works, but `client.messages.parse()` can obscure the cause. Models later than Claude 5.5 can end a mismatched structured outputs response with `schema_enforcement_failed`. If the JSON is cut short, `parse()` raises `pydantic.ValidationError` in Python or `AnthropicError` in TypeScript, and the error doesn't name the stop reason. If `content` holds no `text` block, `parsed_output` is `None` in Python or `null` in TypeScript. Staying with `parse()` therefore takes two defenses: catch the error, and check the stop reason before reading `parsed_output`. The alternative is `client.messages.create()`, where you check the stop reason yourself and parse only at `end_turn`.